**Screen share in Zoom RTMS**

Screen share in Zoom Realtime Media Streams (RTMS) is separate from video, according to the zoom-rtms skill in the partner-built Zoom Plugin. It has its own message type, msg_type 16, where video uses 15. Its media flag, the bitmask value that selects a media type, is 4, where video uses 2. The skill says that screen share must be subscribed to separately.